A game studio is switching VPN providers, so the network addresses that its staff connect from will change on a single weekend. The infrastructure developer keeps the approved addresses in a Git repository and wants a script to compare them with what the studio's Claude organization has, then push the new list.

The Admin API fits this job. On December 9, 2026, it gained the ability to read and replace an organization's IP allowlist. The capability launched in beta and applied to both kinds of organization: Claude Console and Claude Enterprise (claude.ai).

The two operations shape the script. It reads the current allowlist first, builds the complete list that it wants, and then replaces the allowlist with that list. The capability has its own credentials, beta header, and limits, which the developer should check before the cutover weekend.